To report which PRs merged, which are new, where CI flipped and how review threads moved, a refresh of a status page does not need to re-read its earlier prose. Seven keys stored for each pull request are enough: `repo`, `number`, `workstream`, `draft`, `ci`, `unresolved` and `state`. Keeping those names unchanged lets one render diff cleanly against the next. Each PR gets one such entry in the `workstreams` array of the `artifact-state` JSON, as defined for PR-driven projects by the project-artifact skill in anthropics/claude-plugins-official.